**We show users a feed of thread events from Claude Managed Agents and want advisor consultations styled differently. What do we key on?**

Key on the reserved name `anthropic.advisor`. In Claude Managed Agents (beta), an advisor consultation emits the same thread events as any other session thread, so the event `type` alone won't separate it from subagent work.

The name sits in a different field depending on the event. On thread lifecycle events, such as `session.thread_created`, check `agent_name`. On the advice delivery, check `from_agent_name`. A filter that tests just one of the two fields will miss part of the consultation.

In the Java and PHP SDKs these fields are `agentName` and `fromAgentName`, and in C# and Go they are `AgentName` and `FromAgentName`.